**Which connector reaches mcp.makebox.ai**

The address `mcp.makebox.ai` appears under "What's included" on the Claude marketplace listing for AI CRM by MakeBox, a plugin for working with an authorized customer relationship management location through MakeBox MCP. It is given there as the destination of the plugin's connector. That connector, listed ahead of components such as ai-crm-overview and makebox-crm-api, is named Makebox Crm.